Three documents are mandatory when Claude gathers material for a quarterly earnings update: the press release announcing the results, the 10-Q or 10-K filed with the SEC, and the earnings call transcript. Other items, such as investor slides or a supplemental data file, are picked up only if they are available. The three required items are what the earnings-analysis skill calls primary materials, in Step 2 of the workflow that Anthropic publishes with the earnings-reviewer plugin in its financial-services GitHub repository.